**Turning off Claude Code dynamic workflows for everyone**

There are two ways to stop a whole Claude Enterprise organization from using Claude Code dynamic workflows, the long runs that handle tasks like migrations and audits. In the settings interface, an owner opens Organization settings > Claude Code and switches the Workflows toggle off. Through managed settings, the file `managed-settings.json` gets this entry:

```json
"disableWorkflows": true
```

Restricting only one group is a different job, done by leaving the capability off in that group's custom role.